Eight rules govern each lesson that gets tiered, whether the subject is math, ELA, science or social studies. Their framework stays constant, although the scaffold types, the entry points for tiers and the tests of extension quality are specific to each subject file. R1 covers output structure, R2 standard scope preservation and R3 tier entry points. R4 concerns below-level scaffolds with a density cap, R5 required pedagogical infrastructure and R6 invisible modifications. R7 addresses within-level progressive scaffolding, and R8 sets scope and defaults. Applying every one of them is Step 3 of Anthropic's k12-lesson-differentiation skill.